**When a command should run, but not with the secret in it**

Refusing a Bash command outright stops the work along with the leak. Often the better result is that the command executes after a live-looking `sk_live_` key has been replaced by the placeholder `REDACTED`. Claude Code supports both outcomes, refusal and rewrite, and can apply them on every matching call. The tool for this is a PreToolUse hook, code that intercepts a call before execution: `deny` in `permissionDecision` blocks it, while `updatedInput` paired with `ask` or `allow` redacts it.